**Support reply: a research agent on Claude Opus 5.6 that "hangs, goes silent and loses its cache"**

Thank you for the description of your streaming agent. Each of the four behaviors you report has a known cause in the Claude API.

*"No reasoning appears for a long time, so we cancel."* Please stop cancelling and keep the stream open. Claude Opus 5.6, like Claude Sonnet 5.6, sends a thinking summary after the reasoning has ended, and there is no setting that changes the timing. Two beta features can fill the wait. A streamed estimated token count shows progress, and thinking titles, requested instead of summaries, show the subject Claude is working on.

*"Between tool calls we see nothing."* Look into progress updates, the notes a model writes between calls. Where a model writes them, they are returned as thinking blocks, which hold no text by default. Showing progress updates makes that activity visible.

*"One hard task spent its entire token limit thinking."* Where thinking has taken all of `max_tokens`, Resumable Messages lets Claude pick up that same reasoning in a further request.

*"After we lowered effort halfway through, cache hits dropped."* You changed the top-level effort value. That value and `thinking.type` both form part of the prompt that gets cached, so a change to either can prevent stored content from matching. Fix both at the start and leave them alone for the life of the conversation. For the later steps where you want less reasoning, use per-message effort, which adjusts effort partway through while preserving the cache.